**Version history: Claude Code's wildcard-before-command warning**

The "has a wildcard before the rest of the command" warning changed at two Claude Code versions. Before v2.1.246 it didn't exist, and Claude Code accepted `Bash` allow rules such as `Bash(git * main)` without any warning. Before v2.1.305, an interactive session printed the full warning on stderr. From v2.1.305, an interactive session shows a row below the startup banner and puts the full text in the debug log.